A dashboard that shows a friendly label such as `Claude Sonnet 4.x` beside each Claude rate limit needs a fallback. Only `model_group` entries carry `display_name`, and that label might change, so it suits display and nothing else. A batch entry has just a type and an opaque `rlg_` identifier:

```json
"group": { "type": "batch", "id": "rlg_01Wn3pBz6kCg9vHtQ7mLxD5a" }
```

Those two fields, `type` and `id`, are present in the `group` object of every Rate Limits API entry.